A ferry operator loads Claude spend into a database table that allows one line per project, and the nightly load stops on a repeated "Timetables" project.

Repeats are expected in Usage and Cost Analytics API reports by project and project tag (beta, header `analytics-usage-cost-2026-08-24`). Comparing the rows' IDs and tag values gives the reason:

* **ID and value both match:** the request sets `time_bucket_width` (Java, PHP: `timeBucketWidth`; C#, Go: `TimeBucketWidth`) or groups by another dimension, so each period or combination has a row.
* **ID matches, values differ:** the tag value was set, changed or removed during the range, and every value with usage or cost has a row.
* **IDs differ:** the project was upgraded and is listed under a `claude_proj_` ID and a `chan_` ID.

The table needs to allow several lines per project.